An office manager in Rotterdam keeps a short overview of the add-ons that colleagues use with Claude. A colleague has suggested one for checking Dutch electricity and gas prices, and the manager wants to note what it contains: how many tools it brings and what they are called.

The add-on is Overstappen.nl, a plugin in the Claude marketplace. Under the heading "Tools", its page lists a single entry:

```
compare-energy
```

The manager can record one tool with that exact name, in lowercase and with a hyphen. The name fits the purpose that the listing gives for the plugin, which is helping users compare Dutch energy contracts directly in their chat, including electricity and gas rates from major Dutch suppliers. No other tool appears on the Overstappen.nl page, so compare-energy is the only name that the overview needs.